**`BetaManagedAgentsEventAccumulator`: one method writes, one reads**

`anthropic.BetaManagedAgentsEventAccumulator` supports live previews for Claude Managed Agents in the Go SDK's beta API. `Accumulate` is the input side and receives each streamed event regardless of its type. `AgentMessageText` is the output side: pass it the `EventID` of an `event_delta`, and it returns the message text gathered up to that point. The stream must have been opened with `EventDeltas: []anthropic.BetaManagedAgentsDeltaType{"agent.message"}`.

```go
var acc anthropic.BetaManagedAgentsEventAccumulator
acc.Accumulate(event)                       // every event
text := acc.AgentMessageText(event.EventID) // on an event_delta
```